**Batch results can arrive out of order**

A developer who submits requests in a Message Batch through the Claude API cannot assume that the third result line answers the third request. Results may be given in a different order than the requests. Pairing by position can therefore attach an output to the wrong input. The reliable way to pair them is the identifier that each result line carries, the `custom_id` field.